The Usage and Cost Analytics API and Claude Enterprise Analytics API reports on Claude Enterprise cost and usage began, on December 22, 2026, to show some costs during the month instead of after it closes. These amounts aren't new charges. They can still push the November and December 2026 totals above what an earlier saved report shows. Request both months again and replace the rows you stored.